**Q: Which tools does the insurance agent in Anthropic's cost cookbook have? I'd like to compare it with my own setup.**

The claims-adjuster agent in the Claude Cookbook's Cost Optimization guide for the Claude API has 12 tools in two groups.

Eight are investigation actions:

- `get_claim` retrieves the claim record.
- `get_policy` retrieves the policy bound to a claim.
- `get_customer_history` lists the policyholder's prior claims.
- `lookup_repair_estimate` gets the itemized repair estimate.
- `check_fraud_signals` runs fraud-indicator scoring.
- `get_damage_photos` retrieves damage-photo metadata.
- `calculate_payout` computes the payout.
- `request_docs` requests more documentation from the insured.

The other four are terminal verdict tools, which the agent loop watches for: `approve_claim`, `deny_claim`, `route_to_supervisor` and `refer_to_siu`. The system prompt asks for exactly one of these four at the end of each adjudication.